A growth analyst has three ways to point at the same shoe company: a long number, a link to its Facebook page, and a link copied from Meta's ad archive. She needs to know which one to use when registering the company.

`quickdesign spy add`, the QuickDesign CLI command that registers a brand in the Spy Brands competitor ad library, accepts one input. In order of preference, the options are:

1. A numeric Facebook page ID, such as `258418472728406`.
2. A Facebook page URL: `https://facebook.com/<slug>`, `fb.com/<slug>` or `m.facebook.com/...`.
3. A Meta Ad Library URL, which the QuickDesign skill says to avoid for now.

Her number is the most reliable input. QuickDesign's backend, the BFF, resolves a URL's slug with a Playwright probe, but a numeric ID skips that probe entirely and goes straight to the Meta API.

```bash
quickdesign spy add 258418472728406
```